**The request line a request hook reads**

The request line is the first thing that a request hook, the `request` executable of Claude Code's self-hosted Agent Proxy, reads on standard input. Its target is in absolute form, with scheme, host, and port:

```
GET https://git.example.com:443/org/repo/info/refs?service=git-upload-pack HTTP/1.1
```

The host is lowercase and has no trailing dot, and an international name appears in punycode (`xn--`). The query carries its real values, including parameters that are redacted in the checks the proxy sends to Anthropic.